An engineering manager's team has just pointed its Claude Code runners, which run the sessions, at a newly installed proxy. Developers start sessions, and the sessions sit in the queue. The administrator opens a runner's log and finds a `[runner:error]` line that says to remove `--agent-proxy-url`.

During setup of the self-hosted Agent Proxy, queued sessions combined with that log line call for contacting the Anthropic account team, and the proxy and its rules stay in place while the error is being fixed. The log line separates this case from a similar one. On a small fixed fleet, sessions can also stay queued after a proxy outage once every runner has failed them, and that is fixed by restoring the proxy or its certificates, then replacing a runner.